`NextMessage()`, `All()` and the tool's handler are the three places where an application already using the Go SDK's beta tool runner for the Claude API can add oversight. The handler is the Go function that executes a tool, and an approval gate for tool calls goes inside it. The two methods step through the run so that code can read each message, which is how to inspect or validate what is happening. An existing runner-based program therefore doesn't need rewriting as a manual loop for these purposes.